**Q: I'm new to Claude Code mods and heard saved data can vanish when two sessions write at once. What can I do about it, and does anything fix it completely?**

The data lives in `$.store`, which all local sessions on your machine running your mod share. A read followed by a write isn't atomic, so one session's change can replace another's. Two habits make a lost write less likely.

First, give each item its own key. `$.store.set` changes only its own key, so sessions writing different keys stay out of each other's way.

Second, when several sessions change the same value, call `$.store.get` in your callback right before `$.store.set` and build on that result.

Re-reading isn't a complete fix: a write that arrives between your `get` and `set` is still lost.